**Q: My team has lots of Claude Code tweaks: hooks, custom status lines, and we lean on `/goal` and `AGENTS.md`. Will all of that break when our admin sets `allowManagedModsOnly`?**

Those keep working. The `allowManagedModsOnly` managed setting refuses user-installed mods, which are plugins that run code inside Claude Code, and it leaves other customizations alone. Hooks that users define in settings files aren't affected, and neither are hooks in a plugin's `hooks/hooks.json`. Status lines and `/goal` are also untouched. `AGENTS.md` support is one of the mods built into Claude Code, and built-in mods keep running under this option. Each built-in mod has its own switch.